A developer building a group music-lesson app in Flutter finds that video tiles attach to the wrong people, and that the screen goes stale when a teacher plugs in a headset or briefly loses the connection. She wants rules for structuring the app's state.

For a Zoom Video SDK Flutter app, the Zoom plugin's preflight runbook (GitHub repository anthropics/knowledge-work-plugins) gives three under its event and state handling step. Participant state is kept keyed by user/session IDs. Subscribe and unsubscribe transitions are reconciled for video, audio and share streams. Reconnect and device-change events are treated as first-class state transitions.

In her app, that means looking each participant up by ID, updating state whenever a stream is subscribed or unsubscribed, and handling the headset change and the reconnect as state changes of their own.